**Q: I'm planning a conference over dozens of separate Claude chats, and I keep pasting the same background at the top of each one. Is there a better way?**

Create a project for the conference and put that background in its project instructions. They are particularly useful in two situations: when you're working on focused tasks, and when you need Claude to maintain consistent context across multiple conversations within the same project. Your planning work fits both. The instructions apply only to chats within that project, so hold your conference conversations there. Projects are available to all Claude users, and free accounts can create up to five of them.